`client.beta.sessions.events.stream(session.id)` in the TypeScript SDK opens a Claude Managed Agents event stream that the server may end during a quiet period without reporting an error. The end of iteration therefore proves nothing about the session. Track whether the loop left through a terminal break: `session.status_terminated`, or `session.status_idle` with a `stop_reason.type` other than `requires_action`. If it threw or ran out before either, repeat the lossless reconnect: open a new stream, read `events.list()` history, and dedupe on event ID.